**Q: I keep two git worktrees side by side and work on both from one Claude Code session. How do I get my path-scoped rules to kick in for files in the other worktree?**

You have two options: start Claude Code inside that sibling worktree, or move your current session there with the `/cd` command. Either one gets path-scoped rules loading for that worktree's files.

A path-scoped rule is a rule file with a `paths` field in its frontmatter, and its glob patterns are resolved against a base directory. For project rules the base is the directory holding the rule's `.claude` folder, and for user-level rules in `~/.claude/rules/` it is the session's primary working directory.